**Check the product name before scripting key setup**

Similar names hide different procedures for customer-managed encryption keys (CMEK). Claude Platform on AWS has its own setup steps, distinct from those of Claude Platform, and the same is true of Claude Enterprise and Claude Models on Google Cloud (Anthropic managed). An organization on Claude Platform itself, with a key held in AWS KMS, Google Cloud KMS, or Azure Key Vault, can use the three-call Admin API sequence of create, validate, and attach.